**Fresh laptop: what do I install for the Claude async tool loop tutorial?**

*Nothing is set up on this machine yet, and I haven't chosen between Python and C#. Can I reuse the SDK version pinned in an old project?*

Get the latest version of the SDK, since Anthropic's async tool loop tutorial asks for that. The requirements are short:

- The latest SDK version.
- A credential that the SDK can find. On your own computer, sign in with the CLI to get one. Other credential types exist as well.
- .NET 9 or later, for the C# program only.

One more thing helps with a first run: the program comes in five parts that go in order into one file, and nothing runs until the last part is added.